**`settingSources: []` in the TypeScript Claude Agent SDK**

`settingSources: []` sets the settings-source option of the TypeScript Claude Agent SDK to an empty list, which runs the agent isolated from filesystem settings. Without the option, `query()` would load user, project, and local settings. The empty list has a limit: certain inputs fall outside the control of `settingSources`, and the SDK reads them even when the value is `[]`.

```typescript
import { query } from "@anthropic-ai/claude-agent-sdk";

const isolated = query({
  prompt: "Hello",
  options: {
    settingSources: []
  }
});
```